**Q: I heard Anthropic's October 2026 Google launch was only a sidebar add-on for Docs. Is that right?**

That's only part of it. Anthropic's October 6, 2026 announcement had two pieces. One was Claude for Google Workspace, an add-on that puts Claude inside Google Docs, Sheets, and Slides. Released alongside it were new Google Docs, Sheets, and Slides connectors, in beta, which Claude uses to create and edit Google files directly from Claude. The two work from opposite directions: the add-on brings Claude into an open Google file, while the connectors let you start in Claude and have it work on your Google files from there.